**Hi! I'm prototyping a stock-checking bot for my family's hardware store and learn best by copying something close to my own problem. Anything from Anthropic along those lines?**

There's a near match among the Claude Platform thinking examples: "Build an agent that thinks across tool calls." It has you build a small inventory agent, and the agent shows two behaviors.

First, it reasons between tool calls, so thinking takes place in the gaps between one call and the next. Second, it keeps that reasoning from one turn to the next, so the reasoning carries forward as the conversation continues. For a stock-checking bot that makes several lookups and then fields follow-up questions, both behaviors apply.